**A gradual US beta on Pro, Max, and Ultra**

Three Claude plans, Pro, Max, and Ultra, were receiving a new sign-in capability in the US as of Dec 18, 2026. Anthropic described the release as a beta and said the rollout was gradual. The capability lets a user store a site login once so that Claude's cloud browser can sign in on later visits, and its changelog name is "Saved logins for Claude's browser tasks."